**Q: My Claude Code sessions sometimes die because the model is overloaded. Can it switch to another model by itself?**

Yes. Start the Claude Code CLI with `--fallback-model`, which turns on automatic fallback whenever the primary model is overloaded or not available. A retired model is one example of "not available." The flag takes one model or a comma-separated list, and Claude Code tries the entries in the order you wrote them:

```bash
claude --fallback-model sonnet,haiku
```

Here `sonnet` is tried first and `haiku` second. If you want the same chain in every session, put it in the `fallbackModel` setting instead of typing the flag each time. When both are present, the flag overrides the setting.